**How many registrations for a forty-person studio?**

"Do I register forty animators or one studio?" The question came from a developer at a storyboard-software firm whose newest account, an animation studio, had bought raw Claude API access from the firm in place of the storyboard app.

The answer is one. A user profile on Claude Platform, the record that attributes requests to an end customer, stands for the customer. A company gets a single profile no matter how many people work there.

The `access_type` field records the relationship. A customer that buys API access from you takes `"passthrough"`. For a customer that uses your product, leave the field out and the default, `application`, applies. In the Python SDK, the studio's registration looks like this:

```python
profile = client.user_profiles.create(
    name="Example Corp",
    access_type="passthrough",
    external_user_details={"reference_id": "cust-123"},
)
```

Studios that use the storyboard app itself are created without the `access_type` line.